**Q: New to the Anthropic Go SDK here! I made a service account for our organization, and now I'd like to put it into one of our workspaces. I looked for a `New` method under the service account's workspaces but didn't see one.**

The method is named `Add`. Call the beta method `client.Beta.Organization.ServiceAccounts.Workspaces.Add` with a context, the service account ID as a string, and an `anthropic.BetaOrganizationServiceAccountWorkspaceAddParams` value.

```go
// params is an anthropic.BetaOrganizationServiceAccountWorkspaceAddParams
member, err := client.Beta.Organization.ServiceAccounts.Workspaces.Add(ctx, serviceAccountID, params)
```

This adds the service account to a workspace with POST /v1/organizations/service_accounts/{service_account_id}/workspaces. It returns `*anthropic.BetaServiceAccountWorkspaceMember` and an `error`. The positional string is the service account ID, matching `{service_account_id}` in the path.